Once Claude has called a tool through the Claude API, the application that executes it has a duty at each end of the run. Up front, it examines the arguments, every time, and lets the function proceed only afterward. If the run fails, it tells Claude plainly what happened, which gives Claude the information to adjust its approach. Anthropic's tool use tips name these duties as validating inputs and handling errors gracefully.